Letting a request made in a Slack channel draw on the requester's own connected tools, for example a calendar or CRM accounts, is the purpose of a beta feature dated September 24, 2026. Those tools are called connectors, and they serve only the requests of the person they belong to. Anthropic announced the capability in the Claude changelog as an addition to Claude Tag, which is itself in beta.